Auditability and operational control, data lineage and citation, and data handling are sample subjects for conversation about adopting the Model Context Protocol (MCP) in finance. None of the three is a deliverable fixed in advance, and other subjects are not ruled out, because community interest will shape the list over time. They appear as the discussion topics in the charter of the Financial Services Interest Group (FSIG).